`model`, `max_tokens` and `messages` are the three fields set in a basic `client.messages.create` call in the Claude API TypeScript SDK. The example below uses `"claude-opus-5-6"` for `model` and `16000` for `max_tokens`. The `messages` field is an array of `{ role, content }` entries, here holding one user question. The call is awaited.

```typescript
const response = await client.messages.create({
  model: "claude-opus-5-6",
  max_tokens: 16000,
  messages: [{ role: "user", content: "What is the capital of France?" }],
});
```